A session definition that works on first-party Claude Managed Agents can be refused on Claude Platform on AWS when it combines a self-hosted environment with a memory store. The rejection happens at session creation. First-party sessions accept that combination, since both cloud and self-hosted environments can attach memory stores there. On Claude Platform on AWS only cloud environments attach them, and they do so as usual, so a session that needs a memory store has to run on a cloud environment.